# Troubleshooting: nothing migrated to Claude Enterprise in Claude Desktop

**Symptom:** A user's earlier work from the cloud provider setup of Claude Desktop is missing in Claude Enterprise, and no error appears on screen. Claude doesn't display one in this case. The app's `main.log` usually states the reason.

**The migration key is missing.** `importThirdPartyHistoryIntoOrgUUID` has to arrive as a device policy.

**The user is in the wrong organization.** Nothing migrates after a sign-in to another organization.

**Claude opened with the cloud provider.** If you removed the cloud provider keys, one is still set somewhere. If you kept them, the user hasn't clicked **Or sign in with Claude.ai** yet.

**The welcome screen lacks Or sign in with Claude.ai (keys kept).** Either `disableDeploymentModeChooser` remains set or `deploymentMode` is `3p`. Delete both from the policy or profile, and drop `disableDeploymentModeChooser` from your bootstrap server's response too.

**Import is absent from Settings > Privacy.** Look for this line, which Claude logs at every launch:

```
Cowork is not in host-loop mode
```

Tasks are running only in the VM sandbox, and the migration waits. Remove `requireCoworkFullVmSandbox` from the policy or profile, unless your organization needs tasks to run only in that sandbox, then have the user quit Claude fully and open it again. When that key isn't present, contact your Anthropic account team.

**Linux only: the settings file was rejected.** Ownership, permissions or invalid JSON, among other causes, can lead Claude to refuse `/etc/claude-desktop/managed-settings.json` and ignore every key in it. Search for `managed-settings.json` in `main.log`, which is in `~/.config/Claude/logs/`.